Notion's Claude agents, offered through its External Agents feature on Claude Managed Agents, come with several different access permissions. According to product manager Eric Liu, some people will only be able to chat with a given agent, some people can trigger it, and some people can edit it. Liu described these levels to Anthropic while explaining how Notion makes sure that its agents act safely.